**Q: As I recall, the Zoom plugin's navigation example for the Zoom Video SDK for Linux tests whether recording is allowed before starting it, and makes a second audio call to get raw audio. Is my memory right?**

It is. The example gets the recording helper and calls `startCloudRecording()` only when the permission check `canStartRecording()` returns `ZoomVideoSDKErrors_Success`. The check yields a `ZoomVideoSDKErrors` value, which is why the code compares it with the success constant. For audio, the example calls `audio->startAudio()` on the audio helper to start your own audio, and follows it with `audio->subscribe()` to get raw audio callbacks.

```cpp
IZoomVideoSDKAudioHelper* audio = sdk->getAudioHelper();
audio->startAudio();
audio->subscribe();  // For raw audio callbacks

IZoomVideoSDKRecordingHelper* rec = sdk->getRecordingHelper();
if (rec->canStartRecording() == ZoomVideoSDKErrors_Success) {
    rec->startCloudRecording();
}
```